**Q: Two shortcuts I'm tempted by in my oncall-kit fork: writing "Datadog" directly into a skill, and just telling Claude our routing rules in Slack so it remembers them. Any problem?**

Both go against the design of Anthropic's On-Call Kit. A skill that names a specific tool is treated as a bug; the binding belongs in `STACK.md`, the file that maps capabilities to connectors, which keeps skills free of vendor coupling.

The second shortcut relies on channel memory, the facts Claude retains between conversations in a channel. It is convenient, but nobody reviews it. Anything load-bearing, such as criteria, routing and lessons, lives in git, where it does get reviewed. Files always outrank channel memory.